**How do I turn on Resumable Messages, and do the usual "handle this stop" steps for tools still apply?**

Resumable Messages is a beta feature of the Claude API for continuing a turn that paused before Claude finished. Send the `resumption-2026-10-08` beta header and include the `resumption` parameter, for example `"resumption": {"type": "enabled"}`. In the SDK, that parameter is accepted by the beta Messages methods, so call those.

As for the usual steps: not for the same stop. Once a request enables Resumable Messages, its own rules for SDK helpers, client tools, server tools and message threads take precedence over the steps those features describe for that stop. A `pause_turn` from a server tool, for instance, is resumed with its resumption token.